Tracing a Claude Science figure, table or other scientific result back to its origin means finding its version, its time of creation, its code and the packages used by that code. File information depends on where the work ran. Cloud-made figures, tables and protein structures come with a list of their underlying data files, whereas figures and tables from your own computer or server come with the files named in their code. All of this appears when you open the result and select **Details**.